**If the law-student case-brief skill leaves the writing to me, what help does it actually give?**

In every mode, the case-brief skill in Anthropic's claude-for-legal repository tells Claude to ask what you already got from reading: the facts, the issue and the holding as you understand it. Claude is also to provide the blank template in your preferred format and ask pointed follow-ups on thin sections, such as "What were the key facts the court actually relied on?" or "What's the narrow issue vs. the broader question?" It is also told to flag confused or wrong understandings by comparing what you said with the court's actual language and asking which is the rule you'll carry into your outline.